Claude Code users who wanted to know which model handled fast mode by default got a new answer on May 28, 2026: Claude Opus 4.8. Anthropic's changelog said that day that Opus 4.8 had become the default model for this command:

```
/fast
```

Fast mode, then a research preview for Opus 4.8, runs the model at 2.5x its normal speed.